**What one `axt-verify run` checks, and how far back it looks**

`axt-verify` is Anthropic's verifier for the Access Transparency transparency log on Claude Platform, a beta feature served through the Compliance API. The log stores each event as a leaf in a Merkle tree, and signed checkpoints commit to the tree's contents as it grows.

A `run` begins with the newest checkpoint, whose signature and origin line it verifies. It then proves that the log has only been appended to since the checkpoint saved by the previous run. With the log established, it pages through the Access Transparency events on the Activity Feed, rebuilds their leaves and verifies an inclusion proof, the evidence that a leaf sits at a given index. Events it has already verified are compared with what it recorded at the time. The last step writes the new checkpoint and the run's progress to the `--state` file, where the next run picks up.

Reading starts 7 days, measured by `created_at`, before the newest event that the previous run read. Because the feed's delivery time is 2 business days, an event that is listed late or out of order still lands inside a later run's window. The `--overlap` flag sets a different duration.

That window also bounds the re-check. An older event removed from the feed or rewritten there is outside what `run` re-reads. Catching it takes your own exports: keep them, export the same range again later, and compare the two.

Two narrower commands exist. `axt-verify checkpoint` stops after the checkpoint and append-only steps. `axt-verify events FILE` proves that events already in your hands remain committed under the current checkpoint, and it neither reads the feed nor touches the state file. It can also verify a re-export.